The best combination of speed and intelligence on Claude Platform, at $2 for input and $10 for output per million tokens, describes the model for everyday tasks, Claude Sonnet 5.6. A workload that is high in volume and sensitive to latency calls for the fastest model instead. That one is listed from $0.10 per million input tokens and from $0.50 per million output tokens, and its name is Claude Haiku 5.5.